Three conditions let a Go program request up to 300,000 `max_tokens` in a Claude Message Batch (Messages API requests run asynchronously). The model is a supported one, and neither Claude Opus 5.6 nor Claude Sonnet 5.6 qualifies. The batch is submitted on the Claude Go SDK's beta service, `client.Beta.Messages.Batches`. Finally, `BetaMessageBatchNewParams` lists the beta `output-300k-2026-03-24` in its `Betas` field.

```go
params := anthropic.BetaMessageBatchNewParams{
    Requests: longOutputRequests, // []anthropic.BetaMessageBatchNewParamsRequest, on a supported model
    Betas:    []anthropic.AnthropicBeta{"output-300k-2026-03-24"},
}
batch, err := client.Beta.Messages.Batches.New(ctx, params)
```